**Someone else's private project and missing project IDs**

Another person's private project is one example of a project that a user can't open; deleted projects and projects outside the organization are others. If a user's work on their own computer is for such a project, some of the resulting usage is reported with no project ID when a Usage and Cost Analytics API report groups by project and project tag (beta, header `analytics-usage-cost-2026-08-24`). The products that this concerns are Claude Code and Cowork.